To search Rystad Energy's research from inside Claude, a user adds a connector from the Claude marketplace. That connection lets Claude look through Rystad's analytics library and draw in the company's latest research, insights and data commentary. The marketplace lists this connector under the name Ask Analytics.